Which folder rules apply when a game developer on a Mac connects over SSH to a build machine that runs another operating system? Ilse, who owns her studio's Enterprise plan organization, needs the answer before she limits where Claude Desktop may work.

The control is the workspace folder allowlist in Organization settings > Capabilities, where she chooses "Allow only the folders on the list." It is in beta and needs Claude Desktop 4.29.0 or later. Each computer uses the list for its own OS, so a Mac follows the macOS list and a Windows PC follows the Windows list. An SSH session uses the list of the computer it starts from. The developer's session begins on the Mac, so the Mac's list governs it. Note that localhost SSH and WSL are blocked while folders are limited.